**The `Claude Code: Focus Input` command and its keybinding**

`Claude Code: Focus Input` is the command to rebind when the Claude Code VS Code extension needs a key other than `Cmd+Esc`. Open the VS Code Keyboard Shortcuts editor with `Cmd+K Cmd+S`, search for the command name, and assign a new binding. The results may list the command more than once, and in that case every row needs the same keybinding. Rebinding is the alternative to turning off Game Overlay, the system feature that uses `Cmd+Esc` by default on macOS Tahoe and later.